Just 19% of respondents expected AI agents to lead to new products, services or business models within the following 12 months, the lowest share for any outcome listed. Stronger compliance or risk management (23%), faster time-to-market (27%) and revenue growth or new revenue streams (29%) were the other least-expected results. These four figures close out the expected-outcomes ranking in the 2026 State of AI Agents Report on claude.com.